`'succeeded'`, `'errored'`, `'canceled'` and `'expired'` are the four values of `$entry->result->type` on a Message Batch result entry in the Claude API PHP SDK. The spelling `'canceled'` has a single l. When the value is `'succeeded'`, the response is available at `$entry->result->message`, with properties such as `stopReason`.

```php
foreach ($client->messages->batches->resultsStream($batch->id) as $entry) {
    if ($entry->result->type === 'succeeded') {
        echo $entry->result->message->stopReason, "\n";
    } else {
        echo $entry->customID, ' was ', $entry->result->type, "\n";
    }
}
```